SEP-1699, "Support SSE polling via server-side disconnect", is a Model Context Protocol (MCP) proposal created on 2025-10-22 that supersedes SEP-1335 in part. The supersession is partial, not complete. SEP-1699 itself concerns the Streamable HTTP transport and has Final status, which preserves it as a historical record, while the current MCP specification and its changelog give the authoritative requirements.